**Q: Which effort values does `claude-sonnet-5-5` accept, and what do I get if I send none? We're upgrading from Sonnet 5.**

Claude Sonnet 5.5 accepts all five: `low`, `medium`, `high`, `xhigh` and `max`. Effort controls how many tokens the model spends, and you set it with `output_config.effort`. Leave it out on the Claude API and the request runs at `high`.

One caution for your upgrade: the level names match Claude Sonnet 5's, but the calibration doesn't. A given level on Claude Sonnet 5.5 doesn't produce the same amount of thinking as that level on Claude Sonnet 5. Don't carry your old value across. Run a fresh effort sweep instead, meaning you run your evals at the different levels on Claude Sonnet 5.5 and pick from the results.